Dangerous operations call for a rule that prevents them, while informational messages only need to be shown as the operation goes ahead. The README of Anthropic's hookify plugin maps those two needs to two settings: `action: block` for the first and `action: warn` for the second. Blocking keeps an operation from executing on PreToolUse and stops the session on Stop events. Because warning is the default, a hookify rule that leaves out the `action` field warns and allows the operation.